**The Claude model lifecycle: typical timing**

The Claude model lifecycle runs from a model's initial release to its deprecation and retirement. Historically, Anthropic has deprecated most models around a year after their initial release. That figure is approximate, describes past practice, and covers most models rather than all of them. Anthropic recommends that users maintain a general awareness of this lifecycle when relating to models, alongside the practical strategies it suggests for moving from one model to the next.